**Q: My understanding is that MagicSchool doesn't rely on message moderation alone and has other student safeguards too. Correct?**

Correct. Keanon O'Keefe, Senior Product Manager for AI Trust, Safety, and Quality at the K-12 AI platform MagicSchool, listed several safeguards beyond its Claude-powered moderation layer:

- Regular in-chat reminders of the AI's role and its potential inaccuracy, along with prompts to take a break.
- Structured prompting around each tool, separate from the moderation layer, that enforces boundaries and task focus.
- An auto-eval pipeline, meaning automated evaluation, that flags issues arising from model and usage drift.
- Regular testing against real and edge-case scenarios.